**Q: Our company Slack has hundreds of channels. Where does the Brand Voice plugin start when it looks for brand material there?**

The discover-brand skill in Tribe AI's Brand Voice plugin for Claude Cowork has a search-strategies reference that advises searching the #brand and #marketing channels first, because they are the most likely to contain brand discussions. It then points to pinned messages, since teams often pin brand guidelines and decisions. Discussion threads are worth reading too, because they give context on how the brand has evolved over time. For Slack, then, the skill's tips cover three targets: those two channels, the pinned items, and the threads where people discussed the brand.